**Before unblocking a host for a Claude Tag credential**

Two questions come ahead of any edit to a blocking domain entry: does the credential need the host, and is it safe to unblock it everywhere the entry's Bundle applies? If both answers are yes, rewrite the entry with just the hosts that should remain blocked, spelling them out in place of a wildcard that matches yours, or delete an entry left with none. Use claude.ai if the Claude Tag API (beta, Claude Enterprise organizations only) won't accept the edit. These steps clear the `400` credential error `credential_host_restricted`.